Two names in anthropic-sdk-typescript bother Mei, a developer tidying up the hand-written code. One shipped to users some time ago. The other exists only on her branch. She wants to fix both without breaking anyone's application.

The repository's CLAUDE.md treats the cases differently. For the released name, a rename or removal keeps the old name as a deprecated alias, and the deprecation names the replacement. The repository has an instance of this: `toolUseBlock` is kept as a `@deprecated` alias for `toolUse`. The name on her branch was never released, so she simply renames it and ships no deprecated alias.

If Mei also wanted to change behavior that users could depend on, that change would wait for a deprecation cycle or the next breaking release. CLAUDE.md defines a breaking release as a major version, or a minor one below 1.0.